`workflow_run_open` is the error code that Claude Managed Agents (beta) returns when a client tries to archive a dynamic workflow run's thread while that run is still open. The response is a 400, with the code at `error.details.error_code`. The exception is a thread the server has already archived. Clients have no need to archive a run's threads, since the server does it.

```
error.details.error_code: "workflow_run_open"
```